Before approving a new tool, Gareth, an operations manager at a digital magazine, asks two practical questions on behalf of his research team: what do they need in order to connect it, and which of their projects will the assistant be able to work in?

For the Perspective AI connector, which lets Claude run AI-moderated customer interviews, the Claude marketplace listing answers both. The connector requires a Perspective AI account, so each person who wants to use it needs one first. The user signs in with OAuth. After sign-in, Claude works inside the workspaces that the user already has access to. If an analyst on Gareth's team has access to two Perspective AI workspaces, those are the workspaces where Claude works after that analyst signs in.